Setting `inferenceProvider` to an unrecognized value in the root-owned policy file on Linux, in Windows policy under `HKLM`, or in a macOS configuration profile leaves Claude Desktop on third-party (3P) with settings that it has read but can't act on. The same is true when the chosen provider requires a key that is absent or invalid. In cases such as these, what the app displays is a configuration error.